**Q: If I set `betas` on the Anthropic Terraform provider block, that replaces whatever `betas` an individual resource sets. Have I got that right?**

A: No, the two are combined. The provider-level `betas` argument is an optional list of strings, and the provider sends those values in the `anthropic-beta` header. They apply to every resource and data source that has a `betas` attribute, and they are sent in addition to that attribute's own values. A resource that sets its own `betas` therefore sends both its values and the ones from the provider block.